**Q: One of my `type: agent` mocks gave a perfect answer yesterday. Is that gone for good, or is it saved somewhere?**

It's saved, provided the run finished cleanly. A `type: agent` mock is an MCP mock file in which the judge model answers as the server. When a `claude plugin eval` run completes with no error or abort, Claude Code stores each answer those mocks gave in `mock-recordings/` under the results directory.

Look for `ADOPT.txt` in that folder. It lists every recording along with the `.replay/<server>/` directory to copy it into, which sits beside the mock that produced it. Once a recording is copied there, later runs serve the identical call from it instead of calling the model.